**PHP, Ruby, Rust: install steps and client names for Claude Platform on AWS?**

Each language needs two packages.

PHP pairs Anthropic's SDK with the AWS SDK, and the client is `Anthropic\Aws\Client`:

```bash
composer require anthropic-ai/sdk aws/aws-sdk-php
```

Ruby pairs the `anthropic` gem with `aws-sdk-core`, and the client is `Anthropic::AWSClient`:

```bash
gem install anthropic aws-sdk-core
```

Rust turns on the `aws` feature of the `anthropic` crate and adds `tokio` with two features. The client is `aws::Client`:

```bash
cargo add anthropic --features aws
cargo add tokio --features macros,rt-multi-thread
```

Whichever you use, the client signs requests with SigV4, builds the base URL from your AWS region and sends the `anthropic-workspace-id` header. The SDK client for Claude Platform on AWS is in beta.